**Typed references outrank README snippets in Zoom React Native work**

If a README snippet for the Zoom React Native Video SDK contradicts the typed API references, the typed references are the ones to follow. This guidance comes with a concrete example of a README quality problem: the package README's join example repeats its `videoOptions` block. Both the observation and the advice are found on the "Deprecated and Contradictions" page, part of the React Native Video SDK troubleshooting material in the partner-built Zoom plugin in anthropics/knowledge-work-plugins.